A knitting-pattern site lets members upload animated GIFs that demonstrate a stitch, and it asks Claude to write a caption. The captions describe needles and yarn at rest and never the movement. The developer also wonders whether longer animations are running up the token count.

Both questions have one answer: the Claude API uses only the first frame of an animated GIF. Whatever happens later in the loop does not reach the model. Sending the GIF and sending a PNG of its first frame count as the same number of input tokens, so converting one to the other neither saves nor adds cost. Anthropic made this exact swap in a September 2026 Claude Sonnet 5.5 measurement.

If a later moment shows the stitch best, the site should extract that frame itself and send it as a still image.